# Recipe: letting Claude attach a receipt in a web form (TypeScript)

An expense site has no API, only a form with a file picker. Claude can fill it through the browser toolset class, a beta feature of the TypeScript SDK, once `file_upload` is on. That member is disabled by default and needs four ingredients:

1. A driver class, here `MyBrowser`, that implements `file_upload`.
2. The member enabled in `configs`.
3. A `confirm` callable, which approves or refuses calls. Enabling `file_upload` or `javascript_exec` without one makes the constructor raise a configuration error.
4. A `filePolicy`, which confines upload paths.

```typescript
import type { BetaConfirmContext } from "@anthropic-ai/sdk/helpers/beta/toolsets";
import { BetaNodeFilePolicy } from "@anthropic-ai/sdk/helpers/beta/toolsets/node";

const makeConfirm = () => {
  const granted = new Set<string>();
  return async (ctx: BetaConfirmContext): Promise<boolean> => {
    if (ctx.member !== "file_upload") return true;
    return decide(ctx, granted); // your own logic for asking a person
  };
};

const browser = new MyBrowser(backend, {
  configs: { file_upload: { enabled: true } },
  confirm: makeConfirm(),
  urlPolicy, // your check on navigate URLs
  filePolicy: new BetaNodeFilePolicy({
    uploadRoots: ["/task/uploads"],
    downloadDir: "/task/downloads",
    exposeDownloadPaths: false
  })
});
```

The callable may be asynchronous. Resolving to `true` lets the upload proceed, and `false` stops it.

Passing `confirm: null` is no shortcut. The constructor accepts it, but the SDK then turns down every call to every member, including navigation.

`granted` is declared inside `makeConfirm()`, so each invocation produces a callable that remembers nothing yet. Invoke the factory once per toolset, and build a separate toolset for each person filing expenses.

`BetaNodeFilePolicy` checks paths on the filesystem of the process running the SDK, so it protects only a browser that shares that filesystem.